**Q: No eval budget left this month. Can I tell which workflow rules in my Claude API agent's prompt do anything, using only logs I already have?**

Yes, with an engagement census: a count, over existing transcripts, of the artifacts that each scaffold instruction (a workflow rule in the prompt) demands. Look for plan-file writes, forced reasoning blocks, capped or repeated reads, per-edit suite runs and narration phrases.

One correction is required. The marker you search for often appears in the prompt itself, so subtract the prompt's own occurrences from the tally. Suppose a narration phrase turns up 50 times across 40 transcripts, and each transcript includes the prompt, which contains the phrase once. The corrected count is 10. Without the subtraction, static text passes for model engagement. Run the census before you edit any instruction.